**Is there a billing plugin for Claude called BillingMart? What is it?**

Yes. BillingMart is listed among the plugins in the Claude marketplace, where it is described as the "BillingMart.com MCP Server". The listing's short summary names five areas of work: invoice drafts, estimates, client lookup, expenses and billing reports. In practice, the plugin is an MCP server, a piece of software that exposes a set of tools to Claude, and those tools act on a user's BillingMart workspace. Someone who keeps invoices and clients in BillingMart can add it to Claude from its marketplace listing.